The Papermark data room is described in Papermark's Claude marketplace listing as "the secure workspace where modern deal teams manage the documents that matter most." The same listing names the audience the product was built for: private equity, finance teams, venture capital and founders. The Papermark plugin connects Claude to this data room.